Expressing units, dimensions and semantics in tool schemas, attaching provenance and versioning metadata to computed results, and relating the Model Context Protocol (MCP) to existing scientific formats and vocabularies are three open themes in the MCP community. They are titled quantities extension, reproducibility and standards interoperability. Together they form the starting agenda of the MCP Scientific Computing Interest Group, which does not treat them as a complete list and will update it as new interests emerge.